After releasing a quote, a sales coordinator receives a summary page in the conversation and wonders why it was not filed where the previous one sits. The Claude for Manufacturing plugin calls this an offered page: an artifact produced in the conversation that the user opens, reads, and saves or forwards. The plugin uses offered pages for its Sales and Supply Chain command-center pages, and for Operations or Quality whenever the live dashboard could not be published in that run. Each offered page is written as a replacement for the last one, carrying the same sections in the same order. That lets the coordinator put it where the previous version lived and see at a glance what changed. The plugin does not put it there; placing it is the user's job.